**Q: Claude was working on a website for me, and then it showed a form asking for my username and password. Is that a real feature? And is my password completely safe there?**

Claude does have such a feature, called the secure sign-in form. In the built-in browser of Claude Desktop and in the Claude in Chrome extension, Claude may ask you to enter your sign-in details in this form. The request can also come up in scheduled tasks and on single sign-on pages.

The form is designed to keep your password out of the conversation with Claude. "Completely safe" overstates it, though, because the form doesn't remove every risk. It also isn't available in some organizations, including those with HIPAA, zero data retention, or customer-managed encryption keys enabled.